Ahead of a hackathon demo, a student has already defined his Pydantic data classes, loaded a screenshot of stock trades and written a prompt. He is stuck on the last few lines of Python that connect these parts to Claude and produce an answer.

He can copy the pattern from the Claude Cookbook's LlamaIndex multi-modal notebook (March 8, 2024). It creates an `AnthropicMultiModal` LLM, builds a `MultiModalLLMCompletionProgram` (LlamaIndex's program for turning images into Pydantic objects) with `from_defaults`, and calls it:

```python
from llama_index.core.program import MultiModalLLMCompletionProgram
from llama_index.multi_modal_llms.anthropic import AnthropicMultiModal

anthropic_mm_llm = AnthropicMultiModal(max_tokens=300)
llm_program = MultiModalLLMCompletionProgram.from_defaults(
    output_cls=TickerList,
    image_documents=image_documents,
    prompt_template_str=prompt_template_str,
    multi_modal_llm=anthropic_mm_llm,
    verbose=True,
)
response = llm_program()
```

Here `TickerList` is the Pydantic output class, `image_documents` holds the image loaded with `SimpleDirectoryReader`, and `prompt_template_str` is the instruction text. The notebook installs `llama-index` and `llama-index-multi-modal-llms-anthropic` among its packages and sets the `ANTHROPIC_API_KEY` environment variable before this step.